**The `retrieval_function` argument of `evaluate_retrieval` (Claude Cookbook RAG guide)**

`evaluate_retrieval(retrieval_function, evaluation_data, db)` is the Python function that scores retrieval in the Claude Cookbook guide "Retrieval augmented generation". Its first parameter is the retrieval method itself, passed in as a callable. For every item in `evaluation_data`, it calls that method with the item's question and the database `db`, keeps the first returned value as the retrieved chunks, and discards the second. Any retrieval method with that call shape can therefore be scored by the same code.

```python
retrieved_chunks, _ = retrieval_function(item["question"], db)
```